Anthropic's article "Building AI agents for financial services" offers two options for when an AI agent lacks direct integration with a system it needs. Teams can build custom connectors, typically through APIs or MCP (Model Context Protocol), or they can implement middleware, software that bridges the communication gap between systems. For early agentic solutions, the article recommends modern platforms with APIs and standard protocols. Connecting to legacy systems, it says, requires middleware that translates between them while maintaining transaction integrity and audit trails.